"Every helper needs the same formatting rules, but each one checks a different supplier." A procurement engineer was having her lead agent repeat the rules in full inside every assignment, and her code ran the helpers one after another.

The Python Claude Cookbook notebook "Multi-agent teams under latency pressure and budgets" (September 18, 2026) splits the two parts. Its `create_subagents` tool handler takes a shared `base_instruction` and a list, `per_helper_instructions`, with one brief per helper. It spawns one helper per entry, up to the `MAX_HELPERS` cap on running helpers, and builds each task like this:

```python
task=f"{args['base_instruction']}\n\n{brief}".strip() + time_matters
```

The order is the shared instruction, the helper's own brief, then the time-matters sentence. That sentence is present only when `latency_pressure=True`; otherwise `time_matters` is empty. Each helper starts with `helpers[h] = asyncio.create_task(coro)`, so the helpers work in parallel.